Sunita's team reaches Claude through Claude Platform on AWS and works with AWS credentials. A colleague sent her a command for fetching an eligibility list file that targets `api.anthropic.com` with a bearer key, and she needs the equivalent for her setup.

On Claude Platform on AWS, the Download Eligibility List request goes to a regional host and is signed with SigV4, using curl's `--aws-sigv4` option:

```bash
curl https://aws-external-anthropic.$AWS_REGION.api.aws/v1/user_profiles/eligibility_lists/$ELIGIBILITY_LIST_ID/content \
    -H 'anthropic-version: 2026-10-21' \
    -H 'anthropic-beta: platform-efs-attestation-2026-11-05' \
    --aws-sigv4 "aws:amz:$AWS_REGION:aws-external-anthropic" \
    --user "$AWS_ACCESS_KEY_ID:$AWS_SECRET_ACCESS_KEY" \
    -H "x-amz-security-token: $AWS_SESSION_TOKEN" \
    -H "anthropic-workspace-id: $ANTHROPIC_AWS_WORKSPACE_ID"
```

The access key pair is passed with `--user`, while the session token and the workspace ID each go in a header. `ELIGIBILITY_LIST_ID` holds the version's `elst_...` ID. The beta header is required, and only platforms that Anthropic has approved for this can call the endpoint.